A tester at a museum's digital team files a bug against their Windows virtual-tour app: when a guide corrects a typo in a posted message, the app keeps showing the old text. It also misses changes in who may type.

Three callbacks in the Zoom Meeting SDK's `IMeetingChatCtrlEvent` listener interface report changes other than new messages and deletions. `onChatStatusChangedNotification(ChatStatus* status)` is called when chat privileges change. `onChatMessageEditNotification(IChatMsgInfo* chatMsg)` is called when a message is edited. `onShareMeetingChatStatusChanged(bool isStart)` is called when meeting chat sharing starts or stops. The typo bug belongs to the second one, which the Windows chat example in the Zoom plugin for Claude (anthropics/knowledge-work-plugins) implements in its listener class like this:

```cpp
void MeetingChatEventListener::onChatMessageEditNotification(IChatMsgInfo* chatMsg) {
    if (chatMsg) {
        std::wcout << L"Message edited: " << chatMsg->GetContent() << std::endl;
    }
}
```